Finding the right identifier for a cross-organization plugin read starts in claude.ai's settings, which show each Claude Enterprise organization's UUID. The Plugins API takes that UUID, or its equivalent beginning with `org_`, in the `organization_id` query parameter of `GET` endpoints. If the request returns `400`, one thing to check is the format, because anything other than those two shapes is rejected with that status.